**I'm new to this. I posted my AWS workload's identity token to Anthropic's token endpoint and got JSON back. What should a good response contain?**

Look for two fields. When a Workload Identity Federation exchange at `https://api.anthropic.com/v1/oauth/token` succeeds, the response has an `access_token` whose value begins with `sk-ant-oat01-`, and an `expires_in` value counted in seconds.

The success response is described the same way for both AWS paths: a token issued by the AWS STS `GetWebIdentityToken` API, or a service-account token projected into an EKS pod. If you instead see a `401` `authentication_error` with the message `Authentication failed`, the exchange was denied.